**When Claude Office add-in history turns up empty**

An empty history in the Claude Office add-in can mean the data is stranded or that it is destroyed. It is destroyed, beyond Anthropic's ability to restore, when the computer has been rebuilt or its browser profile wiped. It is stranded when the add-in's address has changed: the earlier storage bucket remains on the machine unread while a blank one takes its place. Anthropic's `claude-for-msft-365-install` plugin names three such address changes, a different port, a move from `https` to `http`, and a new host, and each one produces a new origin.